**Reply from a platform team to a bug report about a streamed refusal**

Hi Tomas,

You reported that a streamed answer in your Amazon Bedrock app ended in a refusal while two models on your fallback list were never tried. Here is what we checked.

The platform is not the obstacle. Client-side fallback, the SDK middleware that retries refused requests on the models you list, is available on Amazon Bedrock as a beta. It has the same beta status on Amazon Bedrock (bedrock-runtime), the Claude API, Claude Platform on AWS, Microsoft Foundry, and Claude Models on Google Cloud in both its Anthropic managed and Google managed forms.

We then looked for the two setups in which the middleware does nothing at all. One is a call made outside the beta namespace, and yours uses `client.beta.messages.create`, which is a beta Messages method. The other is a fallback list with nothing in it, and yours has entries.

That leaves streaming. To carry on after a refusal in a stream, the middleware must have a credit token. Not every refusal comes with one, and without it the stream finishes on the refusal no matter how many fallback models are unused. The set of refusals that lack a token differs from one SDK to another, so look up the cases for the language you use.

You can respond in either of two ways. Send the same request again with streaming off, or write your own handling for the refusal in the app.

Regards,
Priya